An integration consultant is building a settings screen for a publishing house that uses Claude on Google Cloud's Agent Platform. The screen has a switch for whether the company supplies its own storage, and he needs the types behind the switch's two positions.

The beta Claude API's Google-managed data controls represent the customer-owned storage control as `BetaGoogleManagedStorageControl`. It takes one of two forms, `BetaGoogleManagedStorageDisabled` or `BetaGoogleManagedStorageEnabled`, and the `type` field discriminates between them. Reading `type` tells the screen which position to show.

When someone flips the switch, the `storage` control is set with `BetaGoogleManagedStorageControlParams`. That is either `BetaGoogleManagedStorageDisabledParams` or `BetaGoogleManagedStorageEnabledParams`, again discriminated by `type`. He sends the change with `POST /v1/user_profiles/{user_profile_id}/providers/google/data_controls`.